**A model update that gets reverted**

An agent is switched to a newer model through a direct API update, and later it is found on the old model again. One cause in Claude Managed Agents, currently in beta, is that the agent is managed as a resource by the Terraform provider: running `terraform apply` restores the model written in that resource. For the migration to last, edit the Terraform resource itself so that it contains the new `model` object with the ID and the settings to keep.